**Building the banner, section titles and footer of a tear sheet**

A banner, section titles and a footer for a Word tear sheet come from prewritten docx-js helpers, not from hand-written styling, under S&P Global's tear-sheet skill (anthropics/financial-services on GitHub). The generated Node.js script first receives a copy of every helper function and constant. The banner and its key-value table come from `createHeaderBanner(...)`. Each section title comes from `createSectionHeader(...)`, and manual paragraph borders are ruled out. The footer is the result of `createFooter(date)`, handed to `footers.default` in the Document constructor.

```javascript
// Returns an array of docx elements: [banner paragraph, key-value table]
function createHeaderBanner(companyName, leftFields, rightFields)
// Returns a single Paragraph with bottom border rule
function createSectionHeader(text)
function createFooter(date)
```